Decades-old Fortran simulation code at a university physics lab is being rewritten by a Claude API agent, which sometimes produces a very long module in a single turn. The research engineer has raised the output allowance so that modules arrive whole, but his client still waits silently for each complete reply, as it did for short answers.

Raising the allowance was right, and it comes with a second change. For agentic work, `max_tokens` is set to 64,000, unless the target model's section of the Effort parameter documentation recommends another value. It can go as high as the model's maximum output when one cut-off attempt would be costly, as a half-written module would be. Responses that large should be streamed, meaning delivered incrementally as they are generated. The engineer therefore switches these requests to streaming, and treats any `stop_reason: "max_tokens"` as a failed attempt.